How a Model Context Protocol (MCP) version passes along version, identity and capabilities determines what the specification calls it. Versions that open a session through an `initialize` handshake, meaning `2025-11-25` and everything before it, are named legacy. Versions that attach this information to each request as metadata, starting with revision `2026-07-28`, are named modern. An implementation able to work with versions from both groups gets the label dual-era.